# Decision Record: Why Snowflake Selected Claude

**Decision.** Snowflake integrated Claude into Cortex Analyst, a product that lets Snowflake customers convert natural language queries to SQL, the database query language. This record follows Anthropic's customer case study on Snowflake.

**Process.** The choice came after Snowflake evaluated multiple AI models.

**Factor one: capability.** The stated reason for the integration was Claude's performance in two areas, reasoning and coding. Arun Agarwal, Snowflake's Lead Product Marketing Manager for Cortex AI, said that Anthropic's Claude models are "raising the industry bar for intelligence." He was more specific about a single version: "Claude 3.5 Sonnet impressed us with its advanced reasoning capabilities, strong knowledge retention, and high coding proficiency — giving us confidence in its ability to power enterprise-grade applications for our customers."

**Factor two: security.** This consideration played a crucial role. Snowflake prioritizes security and privacy, and the case study sees strong alignment with Anthropic's dedication to secure and reliable AI.

**Consequences for customers.** Since Claude now runs inside Snowflake's security perimeter, customers can build and deploy AI applications without giving up governance of their data. They reach Claude by way of SQL, Python or a REST API. These are interfaces that customers already know, and the case study says their familiarity helps with easy adoption.